**Every listed session is quiet, but the agent's calls continue**

An agent can be `paused` on a self-hosted Claude Managed Agents server and still have calls starting or finishing, with nothing in its session list to account for them. That list excludes sessions of coordinators that use the agent as a subagent. Such a session isn't paused, and its sandbox can retain access. The remedy is a pause for each of those coordinators, identified by the agent's presence in their sessions' `agent.multiagent` field, spelled `Agent.Multiagent` in C# and Go.